**Agent SDK app calling `startup()`, slow hooks, initialization timeout. What value should `initializeTimeoutMs` have?**

Two settings work for an Agent SDK application that calls `startup()` and hits `Subprocess initialization did not complete within`. You can set `initializeTimeoutMs` long enough to cover the whole start of the Claude Code process. Alternatively, leave `initializeTimeoutMs` unset, so that up to 10 minutes of reported hook time doesn't count toward the limit. That allowance is for hook time Claude Code reports, and hooks it doesn't report can still cause the timeout.

Check your version as well: before TypeScript Agent SDK v0.3.304, all hook time counted toward the limit.